The Ontora connector for Claude includes a set of tools for interview campaigns, which are groups of interviews around a shared topic, and for their participants. Campaign tools are `create_campaign`, `get_campaign`, `list_campaigns`, `pause_campaign`, `resume_campaign`, `get_campaign_coverage` and `list_campaign_conversations`. For participants there are `add_contacts` and `find_participants`. The connector also lists `get_progress` and `get_interview_guide`.